**One symptom, one edit**

Suppose an agent runs well after an upgrade from Claude Opus 5.5 except that it asks permission too often. Its developer addresses that one behavior and leaves the remaining prompt text alone, since fixes are meant for problems that have been seen. Had the prompts been written for a model older than Claude Opus 5.5, the developer would first have gone through that model's successor guidance, the Claude Opus 5.5 prompting guide. This minimal approach is the recommended migration to Claude Opus 5.6 (`claude-opus-5-6`).